**So with employment-legal's matter workspaces, Claude isn't supposed to look at my other matters while I'm working in one, unless I explicitly allow it?**

That's right. The matter-workspace skill in the employment-legal plugin, from Anthropic's claude-for-legal repository, keeps each client engagement's context in its own workspace, and it tells Claude never to read across matters unless `Cross-matter context` is set to `on`. That setting lives in the practice-level CLAUDE.md, the practice profile at `~/.claude/plugins/config/claude-for-legal/employment-legal/CLAUDE.md`. Suppose you have both `acme-msa-2026` and `zenith-renewal` as matters and are working in the first. Unless `Cross-matter context` is `on`, Claude's instruction under this skill is to leave the files of `zenith-renewal` unread.